**Q: I'd guess smaller companies care most about agents cutting costs, since budgets are tighter. Is that what the State of AI Agents survey found?**

No. In the 2026 State of AI Agents Report on claude.com, enterprises were the group most likely to expect cost savings or reduced operating expenses from AI agents over the next 12 months, at 40%. Startups and SMBs came in at 31% and mid-market companies at 27%. Enterprises also led on higher quality or accuracy of outputs: 43%, against 33% of startups and SMBs and 34% of mid-market firms. The report attributes cost savings to reducing manual effort and avoiding expensive errors, and it says enterprises are particularly positioned to capture those savings at scale.